**Admin API lookup can't resolve a service account ID**

*I join usage data to service account names by calling the Admin API's service account endpoints. One ID per workspace never resolves, and only in workspaces where we run Claude Managed Agents. Am I missing a permission?*

Permissions aren't the explanation here. In every workspace where Managed Agents sessions run, Anthropic creates one service account of its own, with an ID of the form `svac_...`. The Admin API's service account endpoints don't return this account, and it isn't listed alongside the service accounts that you create. It is the account under which the legacy Usage and Cost API reports sessions started with a workspace key or by a deployment. Your join should expect that ID to have no match. Managed Agents is a beta feature.